Requests that worked before a conversation was summarized can begin returning 400 afterward if they still report a remaining task budget. The Claude API does not accept that field alongside a `compaction` block, and it also refuses the field on the call that asks for the summary. The field to remove from both kinds of request is `output_config.task_budget.remaining`, and the feature it conflicts with is on-demand compaction (beta `compact-2026-09-04`).